A bare topic word leaves a tool's job unclear. A function labelled `weather` could return present conditions, a forecast or past records, and the label does not say which. For tool use with the Claude API, where developers define functions that Claude may call, the recommended practice is to be specific, so a tool that reports conditions right now is better called `get_current_weather`. Labels such as `search_database` and `send_email` are likewise clear and descriptive. This choice goes in the `name` field of the tool definition.